**Q: Valid values for `server_timeout_minutes`? And is 40 fine on Claude Models on Google Cloud (Anthropic managed)?**

The field takes an integer from 15 to 60. It sits at the top level of the request and needs the Resumable Messages beta header, `resumption-2026-10-08`. Without a value, the server timeout (how long the API works on one request) is 60 minutes.

Although 40 falls within that general range, it's the wrong choice on Claude Models on Google Cloud (Anthropic managed). Requests there can end after 30 minutes and then have no resumption token, so a 40-minute timeout would come too late. Stay within 15 to 29 on that platform so the pause arrives first:

```json
"server_timeout_minutes": 29
```